**I have a contract PDF already encoded as a base64 string in my Java app. Does Claude need a title or filename with it, or only the data?**

Only the data. In the Claude Java SDK, a PDF is represented by `DocumentBlockParam` from `com.anthropic.models.messages`. You give its builder a `Base64PdfSource` that holds the encoded string, and `.title(...)` is optional.

```java
import com.anthropic.models.messages.DocumentBlockParam;

DocumentBlockParam doc = DocumentBlockParam.builder()
    .source(Base64PdfSource.builder().data(base64String).build())
    .title("My Document")   // optional
    .build();
```

The string goes into `.data(...)` on the `Base64PdfSource` builder, and the finished source object goes into `.source(...)`. Remove the `.title(...)` line and the block is still valid. To send it, wrap it with `ContentBlockParam.ofDocument(doc)` and pass it to `.addUserMessageOfContentBlockParams(...)`.